"Do I open one session per helper and pass messages between them myself?" asks a developer building a wedding-planning assistant, who has saved a coordinator plus helpers for catering and seating.

One session is enough. With multiagent orchestration in Claude Managed Agents (beta, header `managed-agents-2026-04-01`), you create a session that references only the lead agent. In the Python SDK:

```python
session = client.beta.sessions.create(
    agent=lead_agent.id,
    environment_id=environment.id,
)
```

From there the lead delegates as needed to the saved agents in its `subagents.predefined_agents` list, and each works in its own thread inside the session. The lead may also hand tasks to inline agents, unsaved agents that it defines while delegating. Those are on by default and stay available unless `inline_agents` is set to `{"type": "disabled"}`. This setup uses the `multiagent_20261001` type, which Amazon Bedrock doesn't support.